Every variable looks correct in the organization's server-managed settings, yet Fatima's dashboard receives nothing from Claude Code cloud sessions. She searches those same settings for a way to let the sessions talk to her monitoring host and finds none.

Claude Code sends a cloud session's OpenTelemetry export through the session's own network. Whether it reaches the host named in `OTEL_EXPORTER_OTLP_ENDPOINT` depends on the network access level chosen for the Anthropic-hosted cloud environment. No server-managed setting adds domains to an environment's network allowlist.

If sessions can't reach the collector's domain at the chosen level, Fatima adds that domain to the environment's allowlist. She then starts a new session, because the export doesn't pick up allowlist changes in a session that is already running. With metrics export on, the `claude_code.session.count` metric, emitted when a session starts, confirms that data is arriving.